Months ago, a developer at a laundromat chain shortened the validity of Claude's signed login tokens to 60 seconds. She now wants the default back without retyping the issuer, audience and login URL.

For `oauth2_jwt_bearer` and `gcp_service_account_key` credentials, the Claude Tag API (in beta, limited to Claude Enterprise organizations) changes only the `auth` fields that an update includes, and `null` resets an optional one. Because this changes a setting, the secret goes along:

```json
{
  "auth": {
    "type": "oauth2_jwt_bearer",
    "jwt_lifetime_seconds": null,
    "private_key": "PEM_TEXT"
  }
}
```

`bearer` and `basic` behave differently: a sent `auth` replaces the whole object. In all four cases, `auth` must carry the credential's current `type`, which is fixed. Moving the chain to another type would mean deleting this credential and adding a new one.